**Who removes stale files from `/memories`?**

Picture a file called `/memories/todo.txt` that an agent wrote for a task long finished and has not opened since. Removing it is the application's job: a recurring cleanup should delete files like this one once they have sat unaccessed for a long time. The practice is called memory expiration. It is part of implementing the memory tool on the Claude API, where the application runs all file operations and is therefore responsible for the safeguards around them.